A pottery studio's kiosk answers questions from a short firing guide, and its Python developer wants each answer to come with the line it rests on. The open question is where the switch goes in the request.

In the Claude Messages API, citations are enabled on the document itself. Add `"citations": {"enabled": True}` to the `document` content block, next to `source`, `title` and `context`. The question goes in its own `text` block within the same user message.

```python
client = anthropic.Anthropic()

response = client.messages.create(
    model="claude-opus-5-6",
    max_tokens=1024,
    messages=[
        {
            "role": "user",
            "content": [
                {
                    "type": "document",
                    "source": {
                        "type": "text",
                        "media_type": "text/plain",
                        "data": "Kilns are loaded on Fridays. Pickup starts Tuesday.",
                    },
                    "title": "Firing Guide",
                    "context": "Written by the studio manager.",
                    "citations": {"enabled": True},
                },
                {"type": "text", "text": "When can I collect my mugs?"},
            ],
        }
    ],
)
print(response)
```

`title` and `context` are optional. Both reach the model, but cited content comes only from text within `source`.